Live scores, current prices and fresh announcements fall outside what a model learned in training, so a Python app that asks about them needs to give Claude access to the web. With the Claude Messages API, this takes one entry in `tools`. The API runs the searches, and the final response cites its sources.

```python
client = anthropic.Anthropic()

response = client.messages.create(
    model="claude-opus-5-6",
    max_tokens=4096,
    messages=[{"role": "user", "content": "What is the current price of AAPL?"}],
    tools=[{"type": "web_search_20250305", "name": "web_search", "max_uses": 5}],
)
print(response)
```

The entry shown is the basic web search tool, `web_search_20250305`, limited here to five searches by `max_uses`.